# How to switch New Look on or off in the Claude Code VS Code extension

**New Look** (`claudeCode.newLook`) is a setting of the Claude Code extension for VS Code that changes the design of two things: the chat panel and the sessions list. It starts out on for anyone who first installed the extension at version 2.1.339 or later in an up-to-date VS Code desktop app.

## Find out what a window is showing

Type `/` in the chat panel's prompt box. An entry named **Turn off new look** means that this window has New Look on.

## Change the design

These steps need version 2.1.333 or later of the extension.

1. Search VS Code's settings for `claudeCode.newLook`.
2. Select the **User** tab.
3. Check the box for the new design, or uncheck it to turn New Look off. Extension versions before v2.1.335 show a dropdown here instead, where you select **On** (`true`) or **Off** (`false`).
4. Open the Command Palette and run **Developer: Reload Window**. Repeat the command in every open window.

After the reload, the chat panel and the sessions list both show the design you picked. Typing `/` in the prompt box again confirms the result for each window.

## If checking the box changes nothing

When you have checked the box and reloaded, and the design stays the same, update both VS Code and the Claude Code extension. Then run **Developer: Reload Window** once more.